**Does `latest` mean the version our members are running?**

*My status page asks the Plugins API for version `latest` and labels it "in production." Fair?*

Not necessarily. In `GET /v1/organizations/plugins/{plugin_id}/versions/{version}`, a Claude Enterprise endpoint that needs the `read:plugins` scope, `{version}` is a version ID or `latest`. The alias resolves to whatever `latest_version_id` identifies at the moment of the request. Members get the version in `served_version_id`, which can differ, for example when the plugin is pinned and a newer upload is stored but not served. With the Anthropic Python SDK:

```python
client = anthropic.Anthropic()

version = client.organization.plugins.versions.retrieve(
    "latest",
    plugin_id="plugin_01Hq3vX8kZcN2mB7pR4tY9wL",
)
print(version.id, version.manifest_version)
```

Compare that `id` with the plugin's `served_version_id` before you label it, or pass the served ID in place of `"latest"`.